**Six tools for tables and images in Miro**

Tables on Miro boards have three tools that Claude can use: `table_create`, `table_list_rows` and `table_sync_rows`. Images have three as well, each starting with `image_get_`: `image_get_data`, `image_get_upload_url` and `image_get_url`. Together these six make up a quarter of the 24 tools in the Miro connector, which links Claude to Miro through the claude.com marketplace.